Midway through a Claude Managed Agents session, a developer adds a GitHub repository that has well-formed skills in `.claude/skills`, and none of them are discovered. The directory layout is not the problem here; the timing is. Skill discovery happens only as a session begins, covering the repositories mounted at that point. No scan is triggered by adding a `github_repository` resource to a running session.